**When repeated beta headers don't all take effect**

A request like the one below enables both experimental features on the Claude API, which reads every such header:

```http
anthropic-beta: feature1
anthropic-beta: feature2
```

On a platform that reads only one of these lines, the beta in the other line stays off. The fix is one comma-separated header, `anthropic-beta: feature1,feature2`. The platform with this one-header behavior is Claude Models on Google Cloud (Google managed).